**Field reference: `anthropic.SearchResultBlockParam` (Anthropic Go SDK)**

Four fields describe a retrieved passage when a Go program hands it to Claude. They belong to `anthropic.SearchResultBlockParam`, the struct that stands for the Claude API content block type `search_result`. That block type serves retrieval-augmented generation (RAG) with citations, where an application looks up text and Claude answers from it while citing what it used.

| Field | Go type | Example value |
|---|---|---|
| `Source` | plain string | `"https://docs.example.com/auth"` |
| `Title` | plain string | `"Authentication"` |
| `Content` | `[]anthropic.TextBlockParam` | one entry holding the passage |
| `Citations` | `anthropic.CitationsConfigParam` | `Enabled: anthropic.Bool(true)` |

The table splits into two halves. `Source` and `Title` accept string literals with nothing around them. `Content` and `Citations` each need an SDK type: the passage goes into the `Text` of a `TextBlockParam` inside a slice, and the citation setting goes into a struct.

All four values together form this literal:

```go
result := anthropic.SearchResultBlockParam{
    Source:    "https://docs.example.com/auth",
    Title:     "Authentication",
    Content:   []anthropic.TextBlockParam{{Text: "Send the API key in the Authorization header."}},
    Citations: anthropic.CitationsConfigParam{Enabled: anthropic.Bool(true)},
}
```

The last line shows where citations are switched on. The setting lives on the search result block, next to the text that Claude may cite, and `Enabled` receives its value through `anthropic.Bool(true)`. The spelling of the two names also differs by layer: the API calls the block `search_result`, in lowercase with an underscore, and Go code refers to it by the struct name.